Lena, a site reliability engineer, does nearly all her work in a terminal. When she needs to check the login for an MCP server she is debugging, she has been opening a browser just to read the client ID and scopes.

The MCP Inspector TUI, its terminal interface, carries the same information in the **Auth** tab, reached with the `a` key. The tab shows the fields found in the web client's Connection Info panel: authorization status, client registration type, client ID, granted scopes, and the access token.

It clears OAuth state the same way the web client does. That includes revocation: clearing in the TUI also revokes the grant at the authorization server unless the server's **Revoke tokens on clear** setting is off.